# Practice problems: sizing a self-hosted Claude Managed Agents server

Each problem uses the scheduler and dynamic workflow settings of a self-hosted Claude Managed Agents server. `store.backend` is the setting that selects `postgres` or `memory`.

**Problem 1.** With `store.backend: postgres`, `scheduler.max_concurrent_turns` is `200`. How many slots are kept for subagent turns alone?

*Solution.* The extra slots number a quarter of the setting, so there are 50 on top of the 200 turns. Workflow agents have a separate limit equal to the setting, 200 here. At the default of `128`, the figures are 128 turns plus 32 subagent turns.

**Problem 2.** The same setting drops to `8`.

*Solution.* A quarter is 2, but the server never keeps fewer than 4 subagent slots. The setting itself can go as low as `1`.

**Problem 3.** One session has three workflow runs that each want 64 agents at once, with default settings.

*Solution.* Each run fits `workflows.max_live_threads_per_run` (`64`). Together they want 192, and `workflows.max_live_threads` caps all of a session's runs at `128` agents at once.

**Problem 4.** A run needs 3000 agents in total. What happens by default, and which backend can allow it?

*Solution.* The request exceeds `workflows.max_agents_per_run` (`1000`), so the run ends in an error. That contrasts with the per-run live cap, where extra agents wait. The total can be raised to `10000` with `postgres` but only `2000` with `memory`, so `postgres` is required. Both live-thread settings top out at `2000` with `postgres` and `128` with `memory`. All three have a minimum of `1`.

**Problem 5.** Can a session keep 12 runs open?

*Solution.* No. `workflows.max_open_runs` has both a default and a maximum of `10`, and the server refuses to start a run beyond it.